Getting started with the Model Context Protocol (MCP) and running it in production across a large organization are different needs. Questions of the first kind, meaning general support, onboarding and introductory topics, fall outside the remit of the MCP Enterprise Interest Group. Challenges of the second kind, which arise when enterprises deploy MCP, are what that group was formed to discuss.